`headers` on a Claude Tag Bundle credential is subject to three limits in the Claude Tag API. The list must contain 1–16 entries. Each header's `name` can be at most 128 bytes. Each header's `value` can be at most 8,192 bytes. A request that misses any of the three, including one with an empty list, returns `400` with no error code. `bearer` credentials use this list for their secret. The API is in beta, and only Claude Enterprise organizations have access to it.